The API documentation creator is the hypothetical example that Anthropic's "Building Effective AI Agents" guide uses for the evaluator-optimizer pattern. A development team submits an API codebase. A generator agent drafts documentation covering endpoint descriptions, parameters, examples and authentication requirements. A technical evaluator agent validates the draft against the actual code, checking parameter types, endpoint coverage and example correctness. The generator incorporates the feedback and refines the documentation until all criteria are met. According to the guide, this process typically runs 2-4 cycles.